Two colleagues at an agency each configured an MCP server named `github` in Claude Code. Lena's loaded and Marcus's did not, which looked like a bug until they compared setups. Hers was an HTTP server, while his ran locally with `["node", "server.js"]`.

The agency's allowlist mixes a name and a command:

```json
{
  "allowedMcpServers": [
    { "serverName": "github" },
    { "serverCommand": ["npx", "-y", "@modelcontextprotocol/server-filesystem", "."] }
  ]
}
```

Claude Code evaluates each server by its type. Lena's HTTP server is allowed by name, because the list has no `serverUrl` entries that would override name matching for remote servers. Marcus's is a stdio server, and stdio servers must match a command once any `serverCommand` entry exists, so the name `github` does nothing for him. His administrator would have to list that exact command in `allowedMcpServers`.